Sprint planning at a shipping-container leasing firm includes a new item: stop clicking through settings by hand and script how Claude is configured in Slack. The developer wants to know what to request, and from whom, before the sprint starts.

The Claude Tag API fits, since it manages Claude Tag in Slack. Two prerequisites apply. First, it is a beta available to Claude Enterprise organizations only. Second, it takes an Enterprise Admin API key, and a key created in the Claude Console doesn't work, so a credential from there can't be reused.

The person to ask is the organization's primary owner, who creates the key in claude.ai at **Organization settings > API** (https://claude.ai/admin-settings/api-access). The request should name the scopes wanted: `read:claude_tag`, `write:claude_tag` or both.